The confidentiality level in the `matter-workspace` skill of Anthropic's litigation-legal plugin (claude-for-legal repository) takes one of three values for each matter: standard, heightened or clean-team. Heightened prompts extra care in cross-matter settings, where a skill might read files from more than one matter. For heightened or clean-team matters, the skill's `matter.md` template has a "Notes on confidentiality" section for recording why the level applies, who may see the matter files, and whether cross-matter context is permissible even if it is globally on.